A volunteer maintaining a food-bank rota site has written her own random-string loop and her own hashing routine to prepare Claude login requests. She would happily delete both.

Four lines of Python replace them when building a pushed authorization request, the server-to-server call to `https://auth.claude.com/v1/oauth/par` in Sign in with Claude (beta):

```python
import secrets
from authlib.oauth2.rfc7636 import create_s256_code_challenge

state = secrets.token_urlsafe(32)
nonce = secrets.token_urlsafe(32)
code_verifier = secrets.token_urlsafe(64)
code_challenge = create_s256_code_challenge(code_verifier)
```

The argument differs by value: 32 for `state` and `nonce`, 64 for the code verifier. The challenge isn't random; authlib derives it from the verifier, matching `"code_challenge_method": "S256"` in the request. These lines run on each sign-in click. `state`, `nonce` and `code_challenge` go into the JSON body, and `state`, `nonce` and `code_verifier` are stored in the user's session.